**Decision guide: four tests before routing a workload to Claude's Message Batches API**

A publisher wants Claude to write alt text for a photo archive. Four tests show whether the Message Batches API suits the job. This API takes ordinary Messages API requests and runs them asynchronously. Its endpoint is `POST /v1/messages/batches`, and Java SDK code reaches it through `client.messages().batches()`.

**Test 1: Can the answers wait?** Batched requests cost 50% of standard prices, and the trade is time. Most batches are done within 1 hour, but the maximum is 24 hours. An archive job with no reader waiting on screen passes.

**Test 2: Does the work fit?** One batch holds up to 100,000 requests or 256 MB. The publisher has to watch both numbers, since a batch with far fewer than 100,000 requests can still reach the size limit. Work beyond either limit is divided among several batches.

**Test 3: Are the needed features allowed?** Most Messages API features work in a batch, among them vision, tools and caching, so image prompts are fine. The exclusions are these:

| Not allowed in a batch request | Note |
|---|---|
| `stream`, `speed`, `fallbacks` | Barred even where the Java builder has the method |
| `max_tokens: 0` | Barred on the same terms |
| Async tools | The wait tool, or `status` on a `tool_result` |

**Test 4: Will the output be collected in time?** Results remain available for 29 days. That period is counted from the creation of the batch, not from its completion, so the publisher schedules the download against the submission date.

A workload that fails test 1 or test 3 does not belong in a batch. Tests 2 and 4 are settled by splitting and scheduling.